A ticket-tagging script calls a previous Claude version through the Claude API, and its maintainer wants it to run on Claude Haiku 5.5 instead. The guides for Claude Opus 5.6, Claude Sonnet 5.6, and the pair Claude Fable 5.2 and Claude Mythos 5.2 target other models. For this move the maintainer needs the "Claude Haiku 5.5 migration guide", which is listed among the Claude Platform migration guides.